A junior litigator, Samuel, opens a draft produced by his new legal plugin and finds `[verify]` next to the case citations. He wants to know what the flag means and what he failed to set up.

Plugins in Anthropic's Claude for Legal collection (repository anthropics/claude-for-legal) flag citations as unverified unless a research tool is connected. The repository's QUICKSTART.md gives the reason: without one, every cite comes from training data, not a current database.

How to connect depends on where the plugin runs. In Claude Cowork, the desktop app, Samuel goes to Settings → Connectors and adds CourtListener. In Claude Code, the plugin already lists the research MCP, its connection to the research tool, in its config, and he is prompted to authorize it the first time a skill needs it.